A warehouse startup sent Claude a request to print shipping labels in a desktop carrier program. The reply described a click, yet nothing moved on their machine. That is how the computer use tool on Claude Platform works: `computer_toolset_20260801` is a client toolset, which means Claude requests actions and the developer's application performs them on its own container or virtual machine.

The missing piece is an executor. It iterates over every `tool_use` block in the response, in order. For each block it picks a handler using the member `name` (the specific action, such as `left_click` or `type`) together with `toolset_name`, which is `"computer"`. The handler then performs the action on the startup's virtual machine, using the block's `input`, such as `{"coordinate": [640, 60]}`. The outcomes go back to Claude as `tool_result` blocks in a new `user` message.